The new-employee mental model is Anthropic's suggested way to picture Claude while writing a prompt: brilliant, but recently hired and lacking context on your norms and workflows. Its practical consequence is that precision pays off, because the more precisely you explain what you want, the better the result. The model comes from the "Be clear and direct" principle and holds for current Claude models, including Claude 4.6 and later models and Claude Haiku 4.5.